**Q: Someone described MCP as "transport agnostic." What does that mean in practice?**

It means the Model Context Protocol (MCP) does not tie the client and the server to one communication method. The transport is the channel that carries messages between an MCP client and an MCP server, and it can be standard input/output on one machine, HTTP, WebSockets or another network protocol.

What stays constant is the set of messages. MCP standardizes message types such as `ListToolsRequest` and `CallToolRequest`, and those types keep the components working together whichever channel is underneath. A client asking a GitHub MCP server for its tools sends a `ListToolsRequest` and gets a `ListToolsResult`, over standard input/output and over WebSockets alike.